**Q: We support several trusted issuers per workspace, so our express setup endpoint should append whatever Claude sends, correct?**

It should replace them. In express admin setup for Enterprise Managed Auth (Claude connectors, Team and Enterprise plans), your setup endpoint accepts a `PUT` with `ema_issuer`, stores that URL as the only trusted issuer of the token's workspace, and turns on Enterprise Managed Auth. If you use tenant IDs, return yours as `aud_tenant`:

```http
PUT /ema/trusted-issuer HTTP/1.1
Host: auth.example.com
Authorization: Bearer setup-access-token
Content-Type: application/json

{"ema_issuer": "https://identity.anthropic.com/issuers/<issuer-id>"}

HTTP/1.1 200 OK
Content-Type: application/json

{"aud_tenant": "your-tenant-id"}
```

Say on the consent screen that approval replaces current issuers. Administrators add further issuers in your admin settings.